**Q: I've built sales dashboards for years and distrust averages with no context. My understanding is that the PandaDoc plugin's signing report for Claude states how its numbers were derived. Is that so?**

That's right. The skill is `pandadoc-signing-velocity`, part of the PandaDoc plugin in the Claude marketplace. Its listing says the report is "Computed client-side with the sample size and method stated." The signing pipeline report it builds has four components: status counts, average time to sign, value in flight, and documents that are stuck. Because the sample size and the method come with the figures, you can see what an average time to sign rests on.